# Troubleshooting: async Python API client with missing or mixed results

These entries use the fixes Claude gave while reviewing an `aiohttp` client in the Claude Cookbook "Memory & context management with Claude Sonnet 4.6" (published May 22, 2025), a demo of the memory tool, which stores Claude's notes in files between conversations.

**Failed requests vanish.** The original code counted errors but stored only successes. Return every outcome as a `FetchResult` dataclass (fields `endpoint`, `status`, `data`, `error`), so all results are captured in one shape, then filter on `r.is_success`, which is true when `error` is `None`.

**A second `fetch_all()` call includes the first call's data.** Results were piling up on the instance. Once the client holds no shared mutable state, it is reusable and repeated calls are safe.

**The collection loop is more complicated than needed.** Replace `asyncio.as_completed()` with `await asyncio.gather(*tasks)`. Claude judged it simpler and cleaner for fetching a list of endpoints, since it manages the concurrency and returns results in order.

**Summary numbers depend on instance state.** Pass the results in:

```python
@staticmethod
def get_summary(results: List[FetchResult]) -> Dict[str, Any]:
    successes = sum(1 for r in results if r.is_success)
    errors = len(results) - successes

    return {
        "total_responses": len(results),
        "successful": successes,
        "errors": errors,
        "success_rate": successes / len(results) if results else 0,
    }
```

The final condition sets `success_rate` to 0 for an empty list.

**Progressive or streaming updates require state on the instance.** Only when that is absolutely needed, set `self._lock = asyncio.Lock()` in `__init__`, loop over `asyncio.as_completed(tasks)`, and change `self.responses` and `self.error_count` inside `async with self._lock:`. Claude's review still strongly preferred the stateless design.